Imagine configuring email on a self-hosted Claude Managed Agents server a week after risk detection began running. The sessions that daily checks found during that first week won't be mailed to anyone, because the server lacked `mail` settings when they were found. From then on, a message about flagged sessions goes out only when the daily check turns up high-risk sessions that are new.